Giving every cell the same margins, flagging a header row and centering cell content vertically each take one option in the `docx` JavaScript library. In the table example from `docx-js.md`, the docx skill tutorial of the resume-generator demo in anthropics/claude-agent-sdk-demos, the cell margins are 100 at top and bottom and 180 at left and right, declared a single time. The options and where they go:

```javascript
// on the Table: set once for all cells
margins: { top: 100, bottom: 100, left: 180, right: 180 },
// on the TableRow: header row
tableHeader: true,
// on the TableCell: vertical centering
verticalAlign: VerticalAlign.CENTER,
```